A consultant who sets up security automation for several clients dislikes finding a mistake at the last moment, when she tries to put a finished file live and it fails. She wants errors caught while the file is still on her machine.

The CrowdStrike Falcon Fusion plugin, listed in the Claude marketplace, says it enforces discipline that prevents common failures, and two of its rules apply here. First, every action in a workflow gets a version constraint. Second, the workflow YAML is validated locally before import. According to the listing, that local check catches errors that would otherwise surface only at deploy time. The order matters for her: Claude authors the YAML, validates it against the Charlotte JSON schema, and only then imports the Falcon Fusion workflow to her CID and releases it.